Timed-out requests for advice remain inside one reported score, whereas attempts where load kept the advising model out were re-run, 279 of them in all. Anyone reading the 90.1% result, drawn from 1,845 scored attempts on Anthropic's internal agentic-coding benchmark, should keep both treatments in mind. The runs paired Claude Opus 5.5 as executor, the model doing the task, with the released Claude Fable 5.1 as advisor on September 19 to 20, 2026.